Review can come after a round or before it. An eval hill-climbing loop, which edits a Claude-powered app and reruns a fixed eval, normally applies its edit first and leaves the developer to look over the outcome. A developer who prefers a checkpoint can instead have every diff presented for a yes/no decision ahead of the run. The mode is agreed as part of the plan, and the loop remembers it in the `approve_each_round` field of `_state.json`.